Requests in a Claude batch may open with identical content, such as one long document followed by a different question each time. Caching that common opening, called the prompt prefix, lowers both cost and latency. The feature that does this is prompt caching, and it works with batch processing on the Message Batches API. Hits are provided only on a best-effort basis there, since batch requests may run at the same time and in no fixed sequence.